A plant manager is deciding whether to let her team hand defect paperwork to Claude, and first she wants to see the steps it will take from start to finish.

The `ncr-writeup` skill in Anthropic's Claude for Manufacturing plugin, which writes nonconformance reports (NCRs), lists them in its quick start. Claude captures the finding in structured form, then cites the requirement, flagging the report as blocking if none can be located. It scopes the suspect quantity and shows the reasoning. It locates the parts across all five locations and recommends containment per location, ordered by urgency. It searches prior NCRs and CAPAs (corrective and preventive actions) and checks whether the earlier fix held. If parts are at a customer, it drafts an escape notification against its clock. Last, it writes the register row and updates the Quality Register.